**Client secrets in MCP's OAuth Client Credentials extension**

The client secret format of the OAuth Client Credentials extension for the Model Context Protocol (MCP) has the client send its credentials directly to the authorization server's token endpoint:

```
POST /token
grant_type=client_credentials
client_id + client_secret
resource=<MCP server URI>
```

The returned `access_token` serves as the Bearer token in MCP requests. Client secrets are long-lived credentials that grant access without user interaction. If one leaks, an attacker can silently authenticate as the application until the secret is rotated.